**There are custom roles in our Claude Enterprise API results that nobody on my team remembers making. Are we seeing another organization's roles? And can I delete them with the same key?**

You're seeing your own. The catalog that the Admin API returns is limited to your organization's custom roles. Those roles come from two places: someone defined them in claude.ai organization settings (claude.ai/admin-settings), or Anthropic provisioned them. Either could explain roles your team doesn't recognize.

Deleting through the API isn't possible, because custom roles are read-only there. The endpoints list roles, fetch a role and show its permissions, and that's all. Reading needs only an organization-level key with the `read:members` scope. Custom roles are managed in claude.ai organization settings, so go there for changes.